**Preparing Claude Code for a complex task**

Before asking for a dashboard of the products that UK customers return most often, a developer can have Claude study the existing code:

```text
analyze the database schema
```

A multi-part feature such as user profiles can be written as a numbered list, with the database table first, the API endpoint second and the webpage third. Anthropic recommends both habits for Claude Code: letting Claude explore before it changes anything, and splitting complex work into step-by-step instructions.